**I'm new to administering our Claude organization. Who configures the allowed IPs, and how does Anthropic decide whether to let a request in?**

The IP allowlist (beta) is configured by an organization admin or owner, who enters a list of IP ranges in settings. That one list applies to the whole organization. If you prefer to update it from your own systems, the Admin API can change it too.

Enforcement happens request by request. When a request that the allowlist covers arrives, Anthropic looks at the public IP address it came from and checks that address against your ranges. An address that isn't allowed gets the request denied.